**My understanding is that retries in the Anthropic C# SDK come down purely to the HTTP status code. Correct?**

Only partly. The status codes that the SDK retries are 408 Request Timeout, 409 Conflict, 429 Too Many Requests and the 5xx server errors. Two things fall outside that picture.

First, connection errors and timeouts are retried as well.

Second, a response header can overrule the status. When a Claude API response includes `x-should-retry`, whose value is `true` or `false`, the SDK obeys the header in place of the status code. A 5xx response marked `x-should-retry: false` isn't retried, and a response marked `x-should-retry: true` is treated as retryable even if its status isn't on the list above.